**My plugin's hook just runs one of my own files with `bun`. It installs nothing, so why does the Claude plugin directory's scan complain?**

The runtime is the issue. Both `bun` and `deno` can download whatever the file imports, so a command in a hook, skill, or script that runs a file with either one is reported as **Installs code in a way the directory can’t check**. If your organization has Verified status, the scan refuses a new plugin with that problem, or an update that adds it.

Run the file with `bun --no-install` or with `node` instead. A hook that runs a non-shell file from the plugin is still held for a reviewer under a separate check, **Scripts the validator couldn’t follow**.